**Q: I'm new to Claude Managed Agents and keep seeing `memory_store` mentioned. What is that thing, and where does it live?**

A `memory_store` is a named container that holds an agent's memories. Its scope is a workspace. In the Claude API, where the memory store retrieval endpoint is in beta, a store is represented by a `BetaManagedAgentsMemoryStore` object and identified by an ID of the form `memstore_...`.

The container becomes usable to an agent once you attach it to a session through `resources[]`. Doing so mounts the store as a directory that the agent can both read and write. To look at a store's details, such as its `name` and `description`, call `GET /v1/memory_stores/{memory_store_id}` with the store's ID.